Which settings are actually in effect for a Claude Enterprise organization, and what does its security posture look like? The Compliance API answers both once it is turned on, and it also supplies metadata covering names, types, roles, and groups. The Enterprise Admin API key making the calls needs `read:compliance_org_data`, a scope that further opens all Plugins API `GET` endpoints and, in beta, all Connectors API `GET` endpoints.